**Channel memory in Claude Tag**

Channel memory is where Claude Tag (Claude in Slack) keeps how a channel should behave, including format, tone and when to respond. Anyone in the channel can write to it by stating the preference and asking Claude to remember:

```text
@Claude remember for this channel: keep replies to three sentences unless someone asks for detail.
```

Its reach is that one channel. It extends to the whole workspace only if Claude saves it as a workspace note from a public channel.